**`Usage.CacheCreationInputTokens` and `Usage.CacheReadInputTokens`**

These two values belong to the `Usage` object of the response that a Messages call returns in the Claude API C# SDK. Their purpose is verification of prompt caching: after sending a request that carries a `CacheControl` marker, read both to see whether the cache was hit. In the snippet, `response` is the result of awaiting `client.Messages.Create`.

```csharp
Console.WriteLine($"cache creation: {response.Usage.CacheCreationInputTokens}");
Console.WriteLine($"cache read: {response.Usage.CacheReadInputTokens}");
```